**Q: We serve Claude Desktop from our Claude apps gateway. Do I have to configure anything so people can pick the 1M context window?**

Generally not, if the gateway server runs Claude Code v2.1.284 or later. Claude Desktop's model picker then offers a 1M context option for each listed model that can run with a 1M context window. These include Claude Opus 4.6 and later, Claude Sonnet 4.6 and later, and the Fable models. The option is the model's `[1m]` variant.

An entry in `models` gets no such option if an upstream that can serve it maps it to a model without 1M support, or if the entry names no Claude model. On a gateway older than v2.1.284, you offer the option by hand with a second entry ending in `[1m]`.